Tomás, a platform engineer, hoped to back up his company's centrally set Claude Code configuration and its company-wide guidance for Claude by pulling both from an API each night. The Claude Compliance API tells him about them but does not hand over their contents.

Calling `GET /v1/compliance/organizations/{organization_id}/settings` returns `claude_code_managed_settings_version`, an integer holding the version number of the organization's Claude Code managed settings (admin setting "Managed settings"). It also returns `organization_instructions_configured`, a boolean that says whether the organization has saved instructions for Claude that apply to every member (admin setting "Organization instructions").

The response includes neither the managed settings themselves nor the text of the instructions. Tomás can log the version number nightly and note when it differs, and he can confirm that instructions exist, but this endpoint cannot serve as his backup.